Planning a family trip, a nurse has flights in one tab, hotels in another and rental cars in a third, and she wonders whether one assistant could weigh it all at once. Penny, a travel company's AI assistant, is described as doing that in a testimonial in Anthropic's article "Building commerce agents with Claude." The company calls a trip one of the most complex things a person buys, with flights, hotels, cars and dozens of options to weigh against each other. According to the company, Penny navigates all of that in one conversation and surfaces the best options and best value. It explained its choice of model provider this way: "We built the latest generation of Penny on Claude because that kind of reasoning is exactly what Claude models are good at."